Nineteen tools are listed for one Claude marketplace plugin that works with a user's inbox. The list opens with `accounts`, `folders`, `emails`, `search`, `thread` and `attachment`, continues with `events`, `event`, `availability`, `contacts`, `team`, `meetings` and `meeting`, and ends with `templates`, `template`, `draft`, `comment`, `action` and `contact-action`. The plugin is Spark, which connects Claude to the Spark app on macOS or Windows.